**Is it safe to send receipts and notifications straight to the `email` value I get from signing in with Claude?**

Not always. In signing in with Claude, a Beta Service, the ID token's `email` claim is the address on the person's Claude account, and it's present only when your authorization request includes the `email` scope, which needs `openid`. That address can be an Apple relay address on `privaterelay.appleid.com` or `private.icloud.com`. Messages that you send might not reach a relay address. When the claim ends in one of those two domains, ask the person for a contact address and send your messages there.